**Q: I want my avatar holding the product in a QuickDesign video, but I'd love to see that shot before paying for the clip. Is there a way?**

There is, and the QuickDesign skill in anthropics/claude-plugins-community calls it the "banana edit pre-stage". It applies to UGC videos where an avatar holds, wears or interacts with a product. The avatar-plus-product composition is first rendered as one image by a Nano Banana edit, and that image is fed as a single `@Image1` to Seedance R2V, the reference-to-video model.

The skill puts the extra cost at about 12-48 credits. In return, both the agent and you see the composition before paying for the 12s video, and the skill reports lower drift mid-render.